**"Duplicate" files and file limits in a Claude Design move**

"Duplicate" is a label the file list can show on items in a project's uploads folder when a standalone Claude Design project is too large to move to Claude. Each marked file is an exact copy of another file that moves, so the project can go without it. Two other rules apply: a file can be up to 32 MB, and a file sharing its name with a folder blocks the move until the file is renamed or deleted.